To link your company's own GitLab or Bitbucket Data Center server to Claude Code, first confirm that you trust it with your saved password or token. Prepare the change next, since connecting leads straight into committing and pushing. Then, in the Claude Code CLI, pass the address of the repository's page to the command, as in `/ship https://git.example.com/team/app`. A question about the server appears, and its default choice leaves out `/ship`'s own commit and push, so pick **Yes**. Claude API keys, cloud providers, Claude apps gateways, and HIPAA-ready organizations can't make this connection.